# Decision guide for clinic supervisors: `assist` or `teach`?

Supervisors who use the legal-clinic plugin from Anthropic's claude-for-legal repository control how its draft skill treats students through the `pedagogy_posture` setting. The setting lives in the supervisor guide for each practice area:

```
~/.claude/plugins/config/claude-for-legal/legal-clinic/guides/<practice-area>.md
```

The skill's stated premise frames the choice. It holds that first drafts consume enormous student time while the educational value sits in analysis and strategy, not in formatting a caption, so a draft built from case notes and practice-area templates frees the student to think. Each draft remains a starting point that the student revises and the professor reviews before anything goes anywhere.

**If students should learn by reviewing and editing, set `assist`.** Claude is then told to produce the work product and flag items for the student to review.

**If students should write the document themselves, set `teach`.** Claude is told not to produce the work product. It asks the student to draft, comments on the result and poses leading questions when the student gets stuck. Two attempts must come before any model paragraph is shown, and that paragraph covers only the section causing trouble. This posture also tracks what the student got right and wrong, which lets the supervisor see progress.

**If you make no choice, `guide` applies.** It is the third allowed value and the default, used both when a practice area has no guide file and when the file exists without a posture.